Claude needs a concrete inefficiency to work on when it designs a workflow fix in Claude.ai. A complaint that a task takes forever supplies none, whereas explaining that staff copy 200 donor records by hand from Salesforce into Excel and then reformat every one points to an exact target. Frank descriptions like this lead to stronger solutions, which is why Claude Academy's workflow improvement planner tells users not to self-censor workflow problems.